Progress updates are eligible for zero data retention (ZDR) on Claude Platform. The eligibility carries one condition: restrictions apply to Covered Models. Progress updates are the short notes that Claude writes between tool calls, shown on the Messages API by setting `thinking.display` to `"updates"`. The feature is in beta on select models and uses the beta identifier `thinking-display-updates-2026-08-18`.